**Q: So far I've only seen Claude Code hooks tied to tool calls. Can one run at other moments, like when I hit enter on a prompt or when Claude is done answering?**

Yes. A hook is a command that Claude Code runs when a chosen event occurs, and several common events have nothing to do with tools:

- `UserPromptSubmit` fires when you submit a prompt, ahead of Claude processing it.
- `Stop` fires when Claude finishes responding.
- `Notification` fires when Claude sends a notification.

For your two cases, `UserPromptSubmit` covers sending the prompt and `Stop` covers the end of Claude's reply. These three, along with `PreToolUse` and `PostToolUse`, are only some of the most common events. Claude Code supports many more.